Someone who runs apps and infrastructure on Railway may want Claude to deploy them, manage them, and help debug them. That requires Claude to have direct access to the person's Railway workspaces. The Claude marketplace offers an integration for this purpose, the Railway connector, whose listing is titled simply "Railway" and carries an "Add to Claude" link.